**If I deploy the 5.2 models through Microsoft Foundry, they run on Microsoft's servers, right?**

No. In Claude in Microsoft Foundry, Claude Fable 5.2 and Claude Mythos 5.2 are hosted on Anthropic infrastructure, so record Anthropic as the host in your architecture notes.

The model IDs there match the Claude API: `claude-fable-5-2` for Claude Fable 5.2 and `claude-mythos-5-2` for Claude Mythos 5.2. Going through Microsoft Foundry doesn't lift the access condition on Claude Mythos 5.2, which is available only to organizations verified through Anthropic's verification programs, such as the Cyber Verification Program.